Someone who has worked out how a report, an analysis or a client message should look often ends up explaining it to Claude again in every fresh conversation, or editing the output until it matches. The Claude feature that ends this repetition is Skills. The person writes the approach down once, with its standards, structure and examples, and from then on Claude loads and follows it whenever the context fits. Because skills run in Claude's secure sandboxed computing environment, Code execution and file creation must be enabled for them to work.